**Reporting a bug or proposing a change to the Claude Code Base Action**

A developer who finds a bug in the Claude Code Base Action, the GitHub Action for running Claude Code in workflows, should file the issue in anthropics/claude-code-action. Pull requests belong in that same main repository, and its README is the place to view documentation. The automated mirror of the `base-action` directory is the wrong place for either issues or pull requests, as the disclaimer file `base-action/MIRROR_DISCLAIMER.md` says.